Anthropic's mcp-builder skill, a guide to creating MCP (Model Context Protocol) servers, tells Claude how to navigate the MCP specification. Claude starts with the sitemap to find relevant pages:

```
https://modelcontextprotocol.io/sitemap.xml
```

It then fetches specific pages with a `.md` suffix to get markdown format, for example:

```
https://modelcontextprotocol.io/specification/draft.md
```

The key pages to review are the specification overview and architecture, the transport mechanisms (streamable HTTP and stdio), and the tool, resource and prompt definitions.